GitHub Enterprise Cloud with data residency can be used for Claude Code cloud sessions. An Owner sets it up by following the admin setup that Claude Code provides for GitHub Enterprise Server (GHES) and entering the enterprise's own hostname, for example `acme.ghe.com`. The GHES support that this setup belongs to is available for Team and Enterprise plans.